**`platformOverrides` in `sessionStatusLine`**

`platformOverrides` lets one Claude Desktop on third-party (3P) configuration, such as a bootstrap server's response, name a different status line program per operating system. It holds a `command` under `win32` (Windows), `darwin` (macOS), or `linux`. The top-level `command` is still required and runs on any system not listed. In a macOS profile, Windows registry policy, or Linux configuration file, set only `command`. Versions before 4.16336.0 reject the whole key when `platformOverrides` is present and show no status line, so add it only after every device has updated.

```json
{
  "sessionStatusLine": {
    "command": "/opt/example/bin/status-line",
    "platformOverrides": {
      "win32": { "command": "C:\\Program Files\\Example\\status-line.ps1" }
    }
  }
}
```